Bringing in colleagues from an acquired company

Greg's accounting firm bought a smaller practice whose twelve employees still use @bellwoodtax.example addresses. The firm's Claude organization was created with a @carverandlane.example address. Greg's fallback idea is to issue each newcomer a second mailbox just so they match.

Extra mailboxes may be unnecessary. A Claude Team or Enterprise organization starts with one allowed email domain, the one used to create it, but Owners can add more after the account has been created. One condition applies: this option is for organizations that are not using domain capture.

Greg is an Owner, so he first confirms that his organization doesn't use domain capture. He then clicks "Add or edit domains" under Domains, enters bellwoodtax.example in the modal that appears, clicks the "+" button and clicks "Save."